**Relaxed-YAML flag values in `ant`**

Relaxed YAML is one of two syntaxes that Anthropic's `ant` CLI accepts for a structured request field given as a flag. It allows unquoted keys, as in `--model '{id: claude-opus-5-6}'`. The other accepted syntax is strict JSON. Scalar fields of a Claude API request need neither, since each maps directly to a flag, the way `name` maps to `--name`.

```sh
ant beta:agents create --name "Triage Agent" --model '{id: claude-opus-5-6}'
```

Agents are a beta resource, which is why the command starts with `beta:`.